Returning to a deck or design made earlier in Claude Desktop for Claude for Government takes two clicks: one on **Artifacts** in the sidebar and one on the item itself. Users who have Cowork will also see the interactive pages Claude has built for them, called artifacts, listed on that **Artifacts** page. Designs and decks come from the Design and Slides beta, which administrators enable and which needs Claude Desktop 6.6395.0 or newer.